Reviewer comments on a Word document can be handed to Claude all together or one at a time. For a contract with five comments, ask "Work through all five reviewer comments as tracked changes." For a single note in a finance memo, ask "Address the partner's comment on the Risks section." The product that takes these requests is Claude for Word, an add-in generally available to Pro, Max, Team, and Enterprise plans. Anthropic's rule for any tracked revision is to review it first and accept it only afterward.